A data analyst remembers that Claude wrote a migration report for him last week, and he also recalls Claude setting up a scheduled job. He has been scrolling back through a long conversation hunting for both.

In a Claude Code project, which is in public beta on Pro, Max, Ultra, Team, and Enterprise plans and runs each task as a thread, both live in the Overview pane beside the conversation. For the report, he clicks the **Context** tab next to **Threads**. It holds the files and folders he added along with the files that threads produced. For the job, he clicks the **+** after the tabs and selects **Scheduled tasks**, which lists the cloud scheduled tasks Claude set up from this project. If the pane is closed, the side panel button at the project's top right reopens it.